**Keeping reasoning intact while tools run (Python SDK)**

For Claude to think again after each lookup, a Claude API agent repeats four steps: request, store the entire response, check for tool calls, and answer every call in one user message. Below, `SYSTEM` is the system prompt, `get_record` the tool and `RECORDS` its data.

```python
response = client.messages.create(
    model="claude-opus-5-6",
    max_tokens=16000,
    thinking={"type": "adaptive", "display": "summarized"},
    system=SYSTEM,
    tools=[get_record],
    messages=messages,
)
messages.append({"role": "assistant", "content": response.content})
if response.stop_reason == "tool_use":
    messages.append({"role": "user", "content": [
        {"type": "tool_result", "tool_use_id": block.id,
         "content": RECORDS.get(str(block.input["id"]), "Not found")}
        for block in response.content if block.type == "tool_use"
    ]})
```

Repeated until `stop_reason` differs from `"tool_use"`, this is the tool loop.